Retained content normally stays encrypted under your own key if your organization uses a customer-managed encryption key (CMEK) with Claude Platform. Only content that Anthropic preserves past standard retention moves out from under it: Anthropic re-encrypts that content outside the customer-managed key so an investigation can carry on without relying on it. The move is visible to you through Access Transparency. Evidence that it took place appears on the Compliance API Activity Feed as an event of type `cmek_preserve`.